A cycling club's trip planner must split a 300-kilometer ride into days, balancing climbs against where the campsites are. The developer wants Claude to work the options out before committing to a plan and needs the exact request to send.

In the Messages API, setting `thinking` to `{"type": "adaptive"}` does it. Thinking is Claude's working-out ahead of the answer, and adaptive means its amount follows the request. With the Python SDK and Claude Opus 5.6:

```python
import anthropic

client = anthropic.Anthropic()

response = client.messages.create(
    model="claude-opus-5-6",
    max_tokens=16000,
    thinking={"type": "adaptive"},
    messages=[{"role": "user", "content": "Split this 300 km ride into three days: ..."}],
)

for block in response.content:
    if block.type == "text":
        print(block.text)
```

The `max_tokens` value deserves attention. Thinking counts toward it, so a limit sized only for the finished plan is too small; it has to leave room for the thinking and the answer together.